Someone who wants an organization-wide picture of what Claude Code Review has been doing, such as the daily volume of reviewed pull requests or the activity in each repository, can get it from one web page. That page is the Code Review analytics dashboard, found at claude.ai/analytics/code-review. Treat its cost numbers as a monitoring aid, because they can differ from what the organization is invoiced.